A device administrator inherits an old MDM profile for Claude Desktop on 3P (third-party). It contains `coworkEgressAllowedHosts` and `coworkVmDiskSizeGB`, and she cannot match either one to the key names her colleagues use today.

Those are the earlier names of two Capabilities keys. Before version 19.28495.0, `allowedEgressHosts` (Allowed egress hosts) was named `coworkEgressAllowedHosts`, and `workspaceVmDiskSizeGB` (Workspace VM disk size) was named `coworkVmDiskSizeGB`. She checks which app version her machines run: the `cowork` names belong to versions before 19.28495.0, and the current names are `allowedEgressHosts` and `workspaceVmDiskSizeGB`. Besides an MDM profile, a key can be set in the local configuration file or returned from a bootstrap server, unless labeled otherwise. Both keys also work with Admin Console deployments.